**A database failure with a silent log**

The health report for a bakery's order-forecasting agent blames the database, so the developer scrolls through the server's output looking for a password complaint or a dropped link. Neither one is there.

In self-hosted Claude Managed Agents, a `not_ready` answer from the readiness check with the `database` check in the state `failed` points first to two causes. The database may have rejected the server's login, for example because of a wrong password, or an open connection to the database may have broken. On the development Docker Compose stack, this log distinguishes them:

```bash
docker compose logs -f cma-server
```

When the log shows neither a rejected login nor a broken connection, the next step is to check that the server can reach the database at all.